# Auditing a codebase with text search before a move to self-hosted Claude Managed Agents

Because a self-hosted Claude Managed Agents server shares its routes, event stream, and error format with the hosted service, an application keeps its SDK after the move. The incompatible parts are specific features, and many can be found by searching the code. Differences come in three kinds, and each search below samples one kind.

**Missing features.**

```bash
grep -rniE "dream|outcome" src/
```

Matches that call Dreams should be deleted, since the server answers them with `404`. Matches that define a session outcome would receive `400`; move the task description into a `user.message` event.

**Features waiting on a server setting.**

```bash
grep -rniE "mcp|github_repository|web|environment_variable|file" src/
```

This pattern is broad, so read the matches. It points toward the five features that are off on a newly installed server: MCP servers, Git repositories, web tools, environment variable credentials, and the Files API. Each one that the application uses has to be set up before its agents are created.

**Features that behave differently.**

```bash
grep -rn "rescheduling" src/
```

A self-hosted server never reports this status. Sessions remain `running` while they retry, so a filter on `rescheduling` finds no sessions. Replace the logic with a watch on `session.error` events whose `retry_status` has the type `retrying`. The field is spelled `retryStatus` in Java and PHP, and `RetryStatus` in C# and Go.

These searches cover examples of each kind rather than every difference, so review the application's remaining Managed Agents calls against all three categories.